SIP Phone is a group of four Zoom Meeting API endpoints in the granular OAuth scopes reference of the Zoom plugin in anthropics/knowledge-work-plugins. According to that reference, every SIP Phone scope ends in `:admin` or `:master`; none is listed without a suffix. The base names are `sip_phone:write:sip_phone` for Enable SIP phone, `sip_phone:update:sip_phone` for Update SIP phone, `sip_phone:read:list_sip_phones` for List SIP phones and `sip_phone:delete:sip_phone` for Delete SIP phone. A complete scope looks like `sip_phone:write:sip_phone:admin`.